The `citations` array can appear on Claude's text blocks when citations are enabled for the web fetch tool in a Messages API request. For a fetched text document, each entry has the type `char_location` and identifies the document by `document_index` and `document_title`, the span by `start_char_index` and `end_char_index`, and the quoted passage by `cited_text`.

```json
{
  "type": "char_location",
  "document_index": 0,
  "document_title": "Article Title",
  "start_char_index": 1234,
  "end_char_index": 1456,
  "cited_text": "Artificial intelligence is poised to revolutionize healthcare delivery..."
}
```